Owkin is a connector listed on the Claude marketplace, and it can be added to Claude so that users interact with AI agents built for biology. The marketplace entry carries the tagline "Interact with AI agents built for biology". According to that listing, Owkin builds AI agents for biology with two stated aims: to accelerate drug discovery and to de-risk clinical trials.